**After a 429 from the Claude API I retry every half second until it works. Anything wrong with that?** *It's crude, I know, but it usually gets through eventually.*

Look at the `retry-after` response header first. It gives the number of seconds to wait until you can retry, and attempts sent before that time might fail, so a tight loop can pile up more errors.

Your handler also needs a branch for a missing header, since not every 429 carries `retry-after`. The 429 returned for reaching the spend cap, the maximum your organization can spend on the API each calendar month, never includes it. So check whether the header exists, wait the stated seconds when it does, and handle the headerless case separately instead of assuming a value.